**I run tmux inside my editor's terminal, and Claude Code doesn't hook up to the IDE the way it does without tmux. What's going on?**

By default, Claude Code connects automatically when you launch it inside a supported IDE's integrated terminal. That auto-detection can fail when tmux obscures the parent terminal. Setting `CLAUDE_CODE_AUTO_CONNECT_IDE` to `true` forces a connection attempt:

```bash
export CLAUDE_CODE_AUTO_CONNECT_IDE=true
claude
```

The same variable works in the opposite direction, since `false` prevents the automatic connection. Its values are the words `true` and `false`. If you also have the `autoConnectIde` global config setting, the environment variable takes precedence over it.